**`model_context_window_exceeded` in the Anthropic PHP SDK**

`model_context_window_exceeded` is a stop reason that the Anthropic PHP SDK (`anthropics/anthropic-sdk-php`) added in version 0.39.0. The release was dated 2026-07-23 and described the value as a new stop reason. It was the only feature listed for 0.39.0, which fell between version 0.38.0 (2026-07-22) and version 0.40.0 (2026-07-24).